**Workflow Design best practices in advanced-workflows.md**

The "Workflow Design" list in advanced-workflows.md, part of the command-development skill in the plugin-dev plugin, gives five best practices for multi-step Claude Code slash commands:

1. **Clear progression**: number the steps and show the current position.
2. **Explicit state**: don't rely on implicit state.
3. **User control**: provide decision points.
4. **Error recovery**: handle failures gracefully.
5. **Progress indication**: show what's done and what's pending.